A marketing manager at a furniture maker notices repeated visits to the wholesale page of her site. She has the visitors' internet addresses and wants to know which tools could tell her more about them, such as location, company or network.

The IPGeolocation.io MCP Server, the official ipgeolocation.io plugin in the Claude marketplace, includes seven IP and lookup tools:

```
lookup_ip
bulk_lookup_ip
get_my_ip
lookup_company
lookup_currency
lookup_network
lookup_asn
```

For a single address she starts with `lookup_ip`. For a long list there is `bulk_lookup_ip`, which as a bulk operation has a default cap of 1,000 items per request in this server. Her questions about companies and networks match `lookup_company` and `lookup_network`, while `lookup_asn` covers ASN data, where an ASN is the autonomous system number identifying a network. `lookup_currency` and `get_my_ip` complete the group.